Every month, the operations manager of a ski-resort booking site copies one AI invoice by hand into the spreadsheet that tracks Google Cloud spending. The developer, meanwhile, keeps a separate list of who may call Claude for the site's snow-report summaries. Both would prefer Google Cloud to handle the bill and the permissions, but they want Anthropic to keep running the API.

Claude Models on Google Cloud (Anthropic managed) matches that arrangement. Anthropic operates this Claude API, and the application reaches it through a Google Cloud project. Requests authenticate with Google credentials, Google Cloud IAM (Google's access-control system) decides who has access, and charges arrive through Google Cloud Marketplace.

The words in parentheses matter when the team signs up. Claude Models on Google Cloud (Google managed) is a different offering: it is Claude on Vertex AI, which Google operates.